**Q: We already run embeddings plus BM25 through a Retriever. If we add something specialized later, are we rewriting the whole thing?**

No rewrite is needed with the multi-index RAG design from Claude Academy's course on Claude with Google Cloud's Vertex AI. It is modular: each search index is implemented independently behind the same API, and the `Retriever` class coordinates them.

To add a new search method, write an index that implements the same two methods as the others, `add_document()` for adding a text chunk and `search()` for returning chunks and scores. The new index might specialize in named entity recognition, for instance, or handle specific document types. Once it is among the `Retriever`'s indexes, its results are automatically incorporated into the final ranking.